The label **Runs in each session** on a Claude plugin's page on the web, or a server listed separately from the plugin's other connectors, identifies a local MCP server. That means the app launches it as a command, which is also how `.mcpb` bundles are classified. Such a server does nothing in claude.ai chat, which skips it. To use it, run the plugin in Claude Code, or in a Cowork session that is running on your own computer.